**Skills and MCP in Legal Work at Anthropic**

Two mechanisms recur in the Claude workflows that Anthropic's legal team described in December 2025. One supplies instructions, and the other supplies information from other systems.

A Skill is a file containing instructions, scripts and resources that Claude loads dynamically when it is relevant to a task. Skills package expertise into reusable workflows. MCP, the Model Context Protocol, pulls information from other systems into Claude.

The Marketing Material Self-Review Tool shows a Skill at work. It is a self-service tool pinned in Slack, and its skill holds the legal team's historical guidance and review framework. When a go-to-market employee pastes in content, Claude applies that framework, marks issues such as overstated claims, statistical accuracy problems and publicity rights concerns as low, medium or high risk, and proposes fixes before any ticket is filed.

Contract work uses Skills by document type. Associate General Counsel Mark Pike and his colleagues write them to streamline review of specific documents, from NDAs to third-party vendor agreements. These further streamline a redlining workflow in which Claude compares versions in tools like Google Docs and Office 365, highlights what changed and recommends language from the commercial playbook. Inside Google Docs, a reviewer can ask, "Hey Claude, do you think this language would meet our needs?" and get immediate feedback. Pike said this "saves us hours of manual comparison."

Privacy impact assessments (PIAs) combine both mechanisms. They followed similar patterns but were tedious to write from scratch. MCP servers now give Claude access to a Google Drive folder of earlier PIAs, while a Skill tells it which format to use and which concerns to address. A lawyer can then ask for a new PIA based on the previous ones.